**Old spending caps that could lock people out**

A year ago, Viktor set small spending caps in Claude to keep overflow costs modest at his software company. They have rarely been reached. Now the company is about to renew, and he assumes those numbers can stay as they are.

That assumption is risky. The company is moving from a legacy seat-based Claude Enterprise plan (Standard and Premium seats) to the usage-based single Enterprise seat. On the old plan, usage credits let members continue working after reaching their seat's usage limits. After the move, spend limits count all usage, not just usage credits, so a low limit can quickly block users.

Before the move, Viktor opens Organization settings > Usage and reviews limits at all three levels: organization, group, and individual. He checks each figure against everything his engineers use.